**Can Docker tell me which session workspaces are newer than my backup? This is self-hosted Claude Managed Agents on Compose.**

It takes two commands. Filter volumes by label to see only the sessions' `/workspace` volumes:

```bash
docker volume ls --filter label=cma-server.workspace=true
```

Names follow the pattern `<project>-ws-<session-id>`, so each one tells you the project and the session that it belongs to. For the creation time, inspect a volume by name:

```bash
docker volume inspect <name>
```

In a database restore, sessions created since the backup are the ones that lose their `/workspace` files, so save what you need from those as `.tar` archives before starting the sandboxes.